The GitHub plugin's listing in the Claude plugin marketplace showed 319,381 installs. That count belongs to the plugin that connects Claude Code directly to GitHub's platform through the official GitHub MCP server, letting developers create issues, manage pull requests, review code and search repositories from within Claude Code.